When the goal in Claude for Government is to let Claude reach a separate service, such as an agency's own search tool, the thing to add is a connector. When the goal is to alter the way Claude itself works, by giving it skills, slash commands or sub-agents, the thing to add is a plugin. The plugin is also the package type that may include hooks and its own MCP server declarations.